**Reading a single target of a Claude Tag bundle**

Fetching one particular target from a Claude Tag bundle uses the path that ends in the target's ID: GET /v1/organizations/claude_tag/bundles/{bundle_id}/targets/{target_id}. The response is a `BetaClaudeTagBundleTarget`. For TypeScript code built on the Anthropic SDK, the beta method that performs this fetch is `retrieve` on `bundles.targets`, and it expects the target ID first:

```ts
client.beta.organization.claudeTag.bundles.targets.retrieve(targetID, { ...params })
```